Mireille is a freelance developer building an onboarding tool for a chain of veterinary clinics. The tool asks new hires to join the chain's organization on Anthropic's Claude API, and she wants a clear message on screen for each documented way a request can be refused.

The organization Invites resource documents four error codes, and each one has HTTP status 400:

- `already_member`: the address belongs to a user in the organization.
- `cannot_invite_emails_with_unverified_domains`: the domain is not among the verified domains of the organization's parent organization.
- `email_domain_not_allowed`: the organization restricts invites to an allowed list of email domains, and that list is empty or lacks the domain.
- `invite_already_exists`: a pending invite exists for the address.

Since all four share status 400, the status alone cannot tell them apart. Mireille's tool reads the `error_code` value and picks one of four messages.